A command-line tool for a birdwatching society prints one line each time its agent moves to a new stage of cleaning up sighting records. The developer picks the label by counting: first stage, first label. A sturdier method is a lookup by id.

With dynamic workflows in Claude Managed Agents (beta), a workflow run's stages are phases, declared in the `phases` list on `workflow_run.created`. The `workflow_run.phase_started` event has no name, but today its `workflow_run_phase_id` is always the `id` of an entry in that list. The API doesn't promise that every started phase will be listed, so the client prints the id itself when the lookup finds nothing.

```python
def phase_label(phases: list, started: dict) -> str:
    phase_id = started["workflow_run_phase_id"]
    for phase in phases:
        if phase["id"] == phase_id:
            return phase["name"]
    return phase_id
```

In this Python function, `phases` is the saved list for that run and `started` is the phase event.